Hostname filtering works with MCP tunnels in Claude Enterprise when the firewall allows each hostname that your deployment uses. Anthropic gives notice before adding a hostname. For the tunnel client, you may list `elm.relay.anthropic.com` and `maple.relay.anthropic.com` individually or allow `*.relay.anthropic.com` instead. The wildcard replaces only those two tunnel client entries, and with it an added hostname requires no firewall change.